**Q: Implemented `tasks/result` and `notifications/tasks` on my MCP server. Claude Code never calls the first and ignores the second. Why?**

Claude Code doesn't use `tasks/result`, `tasks/list`, or `notifications/tasks`. It follows a task by polling: after your server answers `tools/call` with a task, Claude Code sends `tasks/get` with the `taskId` and repeats it once per poll interval.

The outcome therefore has to appear in your `tasks/get` responses. On success, send status `completed` with the tool's normal result in a top-level `result` object. On failure, send status `failed` with a top-level `error` object `{ code, message, data }`. A result available only through `tasks/result` never reaches Claude.